An eDiscovery horizon that outlasts your content-retention window requires an early export, because the Compliance API has no way to return material that retention already removed. Copy chat and file content out while the window is still open. The setting that determines this window for chats, files, and projects is the organization's claude.ai retention policy, and a user's deletion can end availability earlier than the policy would.